Moving up to 10x faster in some cases is the speed gain that Schrödinger reports for its software development. On the projects where the tool fits best, Schrödinger says, an idea becomes working code within minutes, where it used to take hours. The tool behind this claim is Anthropic's Claude Code, and Schrödinger says it looks forward to further transforming how it builds and customizes its software as it keeps working with Claude.